**Q:** New to this! I made a deck with Slides in Claude Desktop on third-party (3P), and I'd love to share it with my teammate inside the app and have it pull live numbers through one of my connectors. Where do I set that up?

**A:** Neither is possible there. In Claude Desktop on 3P, designs and decks made with Design and Slides can't be shared with other users, and they can't use connectors.

To get the deck to your teammate, open it, click **Export**, and pass along the file. Decks export to PowerPoint, PDF, and HTML, and designs export to HTML, PDF, and PNG.